**Weird result: my call at `high` effort thought less than my call at `medium`. Is something broken?**

A result like that can come from ordinary run-to-run variation. Effort is the Claude API setting for token spend per response, and the tokens used at one level change between runs. Anthropic saw the same inversion in three runs on Claude Opus 5.5: thinking at `high` ranged from 19 to 116 tokens, thinking at `medium` ranged from 77 to 97, and so one `high` run came in below every `medium` run.

A single pair of calls is too little evidence for ranking levels. Send many prompts at each level and compare the averages.